Priya maintains an open-source charting library, and months ago she wrote down the project's build steps and style rules in a file called AGENTS.md. She wants to try Claude Code on a bug, and she wonders whether she first has to rename or rewrite those notes so the tool will pick them up.

She doesn't. When a project has no CLAUDE.md file, Claude Code reads AGENTS.md instead. Both are files that hold a project's instructions, and Anthropic says that projects already keeping their instructions in AGENTS.md work as they are. Priya can leave the file where it is, under its current name, and open the repository in Claude Code.

The condition that matters is the missing CLAUDE.md: the fallback to AGENTS.md applies to projects that don't have one. It also needs Claude Code 2.1.277 or later, or 2.1.281 or later in some setups.